**Long tool calls and restarts: how patient is the tunnel proxy?**

*When we redeploy the MCP tunnel proxy, how long do running requests get? I'd also like noisier logs. Are those settings mandatory?*

Both are optional. `shutdown_timeout` sets how long the proxy waits for in-flight requests during a graceful shutdown, and it is `30s` if you omit it. `log_level` accepts `debug`, `info`, `warn` or `error` and defaults to `info`.

```yaml
log_level: debug
shutdown_timeout: 30s
```

Four fields are always required: `listen_addr` (the address and port to listen on), `tls.cert_file` (path to the server TLS certificate), `tls.key_file` (path to its private key) and `routes` (the map of hostnames or subdomains to upstream URLs). This applies to MCP tunnels on Claude Platform, a research preview feature.